**Q: Do I have to copy files back into each session by hand when we upgrade again? We're temporarily on self-hosted Claude Managed Agents 0.16.x with Docker Compose, and `/workspace` has none of the older files.**

For most sessions, no. Releases 0.16.x and earlier don't mount session volumes, but the volumes stay on disk. Upgrading again returns the files to `/workspace` as they were before the rollback. Files created while on 0.16.x are a different matter, because they last only until the sandbox stops.

The exception is sessions that were archived, deleted, or lost in a database restore. The upgrade deletes their volumes, even with idle cleanup off, so copy those volumes before you upgrade if you need what's in them.